Error messages are easier to place when they sit among the ordinary output lines in the order things happened. A Claude API bash tool integration returns stdout and stderr together in the `tool_result` block, and Anthropic's Python example gets them interleaved by pointing the shell's error stream at the same pipe as its output. Two keyword arguments to `subprocess.Popen` set this up:

```python
stdout=subprocess.PIPE,
stderr=subprocess.STDOUT,
```

The second, `stderr=subprocess.STDOUT`, is the one that makes an error land where it occurred in the text Claude receives.